**I've got a pile of PDFs and an old deck on my laptop. How do I hand them to Claude Cowork for a competitor comparison, and where do the results end up?**

Drag everything into a single folder on your machine, then give Claude access to that folder in the Claude desktop app. This becomes the working folder. Typical contents are the competitor's pricing page PDF, their datasheet, your positioning doc and last quarter's comparison deck. A folder named Competitive / Acme might hold `acme-pricing-page.pdf`, `acme-datasheet.pdf`, `positioning-v7.docx` and `comparison-Q1.pptx`. Claude reads its sources from there and writes the finished deck and the Excel matrix back to the same folder.